The `isX()` methods on a Claude Managed Agents stream event in the Anthropic Java SDK report which kind of event arrived. They include `isAgentMessage()`, `isAgentToolUse()`, `isAgentMcpToolUse()`, `isSessionStatusIdle()`, `isSessionError()` and `isSessionStatusTerminated()`. After a check succeeds, an accessor such as `asAgentMessage()`, `asAgentToolUse()`, `asAgentMcpToolUse()` or `asSessionStatusIdle()` returns the typed event so that its own members can be read. The events come from `client.beta().sessions().events().streamStreaming(session.id())`.

```java
if (event.isAgentToolUse()) {
    var call = event.asAgentToolUse();
    System.out.println("\n[Using tool: " + call.name() + "]");
}
```